`compartment_id` is a read-only string on each Workspace that the `anthropic_beta_workspaces` data source returns in the Anthropic Terraform provider. It identifies the Workspace's encryption compartment. Its use depends on the cloud. For an AWS KMS customer-managed encryption key (CMEK) that isn't bound to a user profile, the value is referenced in the KMS key-policy condition so that the key is scoped to this compartment. On GCP and Azure, Anthropic enforces the compartment binding automatically, and the key configuration does not need to reference the value.